Someone archives a vault, an environment or a subagent that a recurring agent job still relies on. At the next cron trigger, Claude Managed Agents (beta) cannot create the session and treats the error as unrecoverable, so a failed run is recorded and the scheduled deployment is paused. For an archived subagent referenced by the agent, the run's error type is `agent_archived_error`. Finding the cause takes one read of the deployment, because the failed run's `error.type` is mirrored in the field `paused_reason.error.type`.